**I stepped away for coffee, came back, and Claude Code was refusing calls without asking me. Earlier I saw some kind of timer. What happened?**

You probably missed a countdown prompt. In Code Mode, Claude Code's experimental feature in which Claude writes JavaScript that makes tool calls, a permission prompt can show a countdown when no IDE is connected:

```text
Claude Code will automatically block this request in 1:59, to avoid holding up an unattended session
```

If the countdown ends before you answer, Claude Code refuses that call. From then on, later calls that would have shown a countdown are refused with no prompt at all. Send Claude a message to get the prompts back, and answer each one before its time runs out.